**Telegram's Bot API and missing history in the Claude Code plugin**

Telegram's Bot API exposes neither message history nor search. As a result, the bot of Anthropic's Telegram plugin for Claude Code sees messages only as they arrive, and the plugin has no `fetch_messages` tool and no `download_attachment` tool for historical messages. Photos are downloaded eagerly on arrival because there is no way to fetch them later. According to the plugin's README, the assistant will ask the user to paste or summarize earlier context when it needs it.